The start time reported for a local session in the Claude Compliance API can be later than the moment the session really began. This happens when the session crosses its child organization's retention boundary: calls from before the boundary stop being reflected, and the earliest remaining call supplies the time. That time falls strictly after the boundary and never equals it. The field that behaves this way is `created_at`, a UTC timestamp in RFC 3339 format for the first inference call that is still retained.